Someone maintaining a tabletop-game rulebook in a folder of text files wants an agent to find inconsistent terms and fix them, with no browsing and no person approving every small step. The recommended starting setup in Claude Managed Agents matches this: enable the prebuilt toolset, disable both web tools and choose the `auto` permission policy.

```json
{
  "tools": [
    {
      "type": "agent_toolset_20260401",
      "default_config": { "enabled": true, "permission_policy": { "type": "auto" } },
      "configs": [
        { "name": "web_fetch", "enabled": false },
        { "name": "web_search", "enabled": false }
      ]
    }
  ]
}
```

That leaves `bash`, `read`, `write`, `edit`, `glob` and `grep` available. Under `auto`, the server evaluates each call and runs it, denies it or pauses for approval, so the application still needs to answer an occasional pause. Both web tools must be listed, because a bare toolset enables all eight.